**Streaming output instead of polling in Claude Code**

Repeating a prompt on a timer is not the only way for Claude Code to watch something. A script running in the background can send back every output line as a stream, which removes the polling and often uses fewer tokens and responds faster. Claude may take this route when you request a `/loop` whose timing it chooses itself, provided the session has the tool for it. That tool is named Monitor.